An airline's crew-scheduling team deploys everything through Argo CD, including the Claude Enterprise MCP tunnel stack that links Claude to its rostering server. An engineer wants to change a proxy setting, but most configuration instructions are labeled either Helm or Docker Compose, and neither label matches the team's tool.

Argo CD deployments, and those made with `kubectl apply`, follow the Helm instructions. The exception is any section or tab that names Argo CD or `kubectl apply` specifically, which then takes priority. For a setting of `mcp-proxy`, the stack's proxy, the engineer therefore edits under `gateway.config` in `values.yaml`:

```yaml
gateway:
  config:
    log_level: warn
```

Saving the file is only half the job. Whenever a setting is edited on a running install of the tunnel stack, the change has to be applied afterward.